**Errors of Update Compliance Settings**

Update Compliance Settings (`POST /v1/organizations/compliance_settings`) in the Claude API has two error codes of its own, each found in `error.details.error_code` of the response body. `compliance_api_in_use` has HTTP status 400 and means that the Compliance API can't be disabled because a feature of the organization requires it. `sandbox_egress_restricted` has HTTP status 403. The endpoint can also return the general HTTP errors of the Claude API.